**What counts as technical success**

"the trial meets its primary endpoint(s) per the pre-specified analysis" is the default meaning of success in the Clinical Trial Forecast skill (anthropics/life-sciences). It applies only when the person's request, `question.md`, supplies no definition; a supplied one is copied verbatim. The result goes into `success_definition`. Alongside it are `target_description` (design, arms, N, primary endpoint and timepoint, taken from the record) and 3-8 `considerations` for the parameter sheet to weigh, for instance a co-primary endpoint or a dose or population change between phases. The three form the `simulation` field of `project.json`.